AI Capabilities and Limitations is a Claude Academy course about the machine side of working with AI: it teaches how AI is able to work with a person. Its counterpart is the 4D Framework, also called the AI Fluency Framework, which teaches the person how to collaborate with AI. The subject of the course is the AI itself, while the subject of the framework is the human collaborator.